A dynamic workflow in Claude Managed Agents (beta) is read by asking its author, the agent that started the workflow run, to print it. The API exposes the workflow's text on no stream or endpoint, which leaves this request as the route to it. Asking is a paid turn in the session where the run took place, so a tool or assistant acting for a user should say so and get approval first, unless an earlier approval covers it.